"Export Eval Set" is the button that ends the user's review of trigger eval queries, the prompts that test a skill's description, in the skill-creator skill from Anthropic's claude-plugins-official GitHub repository. Before clicking it, the user can edit queries, toggle should-trigger, and add or remove entries on the review page. The click downloads `~/Downloads/eval_set.json`. Several copies may exist, such as `eval_set (1).json`, so Claude is told to check the Downloads folder for the most recent one. The skill stresses this review with the warning that "bad eval queries lead to bad descriptions."